**`"by_plugin"` and the Claude apps gateway**

`"by_plugin"` is an `installationPreference` value that gives each plugin in a Claude Desktop on 3P marketplace its own level. It must not be used in the configuration of a Claude apps gateway, because the gateway doesn't start when the value is present. The field's other values are `"available"`, `"auto_install"`, and `"required"`, each of which applies to a whole marketplace.